**One audit feed for all organizations in a Claude for Government tenant**

Collecting audit events from all of a tenant's organizations with a single key requires a tenant administrator, since nobody else can open the tenant admin portal. If that portal lists **Settings > Compliance API keys**, naming the new key is all it takes. Otherwise the administrator opens **Settings > Admin API keys**, picks **Compliance activity feed** under **This key can read**, names the key and clicks **Create key**, making sure to copy it before clicking **Done**. The result is a tenant-level key for the Claude for Government Compliance API.